During a design review, security engineer Amara is asked why her desktop agent cannot just download and unpack a compressed bundle of instructions from any MCP (Model Context Protocol) server. SEP-2640, the MCP Skills Extension (created 2026-04-23), gives her the argument. Its Core Maintainers removed archives partly because unpacking one from a remote server is an attack surface disproportionate to the benefit. Every host would have to defend against decompression bombs, path traversal, links resolving outside the skill directory, case- and Unicode-normalization collisions that silently overwrite `SKILL.md`, setuid and setgid bits, and non-regular file entries such as device nodes. A host that got any single item wrong would be exploitable by any server it connects to. Serving a skill as individually addressable resources has no comparable surface, so Amara's agent should read files one at a time as resources.